A research assistant runs on Claude Fable 5.1 and drops to an older model under load. On the downgrade, its code also rewrites the system prompt. The developer tests the downgraded turn, sees no edit reported, and ships. The break surfaces later, when traffic returns to the primary model.

This timing is how preserved thinking works on the Claude API. Its prefix check confirms that the conversation before a replayed `thinking` block is unchanged. When a downgrade from Claude Fable 5.1 comes with an edit, such as a re-rendered prompt or tool list that persists, or thinking stripped on the switch, the edit is reported only on the next Claude Fable 5.1 turn.

A useful test therefore continues through the return to Claude Fable 5.1. If a break appears there, inspect what the earlier switch changed in `system`, in `tools` or in the thinking blocks.